Yusuf is a product manager preparing a short talk for colleagues who are new to MCP. He needs one readable piece explaining why the community set up a group around the hints that describe tools, and a table of draft proposals is not what he wants to hand out.

The piece that fits is the Model Context Protocol blog post "Tool Annotations as Risk Vocabulary". The MCP Tool Annotations Interest Group lists it among its resources as the post that frames the motivation for its work. It is published at:

https://blog.modelcontextprotocol.io/posts/2026-03-16-tool-annotations/

For context on his slides, Yusuf can add that tool annotations include `readOnlyHint`, `destructiveHint`, `idempotentHint` and `openWorldHint`, and that the Interest Group explores their role in enabling safe, usable agentic systems across the MCP ecosystem, issuing recommendations and not binding decisions.